Any timeout makes a cloud-cost startup's sync worker throw away its progress and restart its Claude data download from page one. Its author assumed that a position marker works only once.

Compliance API cursors and page tokens are reusable. One taken from a successfully returned page stays valid, and a 5xx, timeout, or network error does not advance the position, so the worker simply repeats the request with the same value.

Long pauses matter only on the local session endpoints. For local session messages, the `page` tokens of a walk (one pass through the pages) expire 24 hours after its first page; past that, restart without `page`. For the local session list, an older token is still accepted, but it is re-evaluated against the current retention boundary and can skip sessions. Both walks should finish within 24 hours.